**Who decides the agent is finished in Claude Managed Agents, my code or the service?**

The session signals it. With a Messages API agent loop the decision is yours, and a simple Python loop exits on a check like this:

```python
if response.stop_reason == "end_turn":
    break
```

Claude Managed Agents (beta) moves that signal into the event stream. A session emits a `session.status_idle` event when the agent has nothing more to do, and your code watches for it:

```python
for event in stream:
    if event.type == "session.status_idle":
        break
```

The `stream` object comes from `client.beta.sessions.events.stream(session.id)`. Breaking out at that event replaces the termination logic you wrote around repeated `client.messages.create()` calls.